**Limiting who can approve a tool call from a Claude Code mod**

A mod author may want approval of a tool call to come only from the permission dialog or from a host's callback, with a refusal carrying the mod's own reason wherever nobody can be asked. Claude Code 2.1.304 made that possible through a field in the answer that a mod's hook returns for `tool.check`:

```
decider: "person"
```

To tell whether the call being checked only reads, the hook can look at a flag on the event, set for read-only tool calls. Version 2.1.304 introduced that flag too, under the name `e.isReadOnly`.